Billing a customer through a user profile on the Claude Messages API can be refused with status 403. If the customer has not authorized the caller to bill them, or the authorization behind the request's credential has ended, `error.details.error_code` reads `user_profile_billing_not_authorized`, without revealing which of the two happened. If the profile is unbillable and the API offers neither a narrower code nor an explanation, the field reads `user_profile_not_billable` instead.